`Delta.AsAny()` drives the second of two type switches used on events from the streaming tool runner (beta) in Claude's Go SDK. The first switch, on `event.AsAny()`, separates `anthropic.BetaRawContentBlockDeltaEvent` from `anthropic.BetaRawMessageStopEvent`. Within a delta event, the second switch picks the field to read: `Text` on an `anthropic.BetaTextDelta`, or `PartialJSON` on an `anthropic.BetaInputJSONDelta`. Each `event` comes from a stream yielded by `runner.AllStreaming(ctx)`.

```go
switch eventVariant := event.AsAny().(type) {
case anthropic.BetaRawContentBlockDeltaEvent:
	switch deltaVariant := eventVariant.Delta.AsAny().(type) {
	case anthropic.BetaTextDelta:
		fmt.Print(deltaVariant.Text)
	case anthropic.BetaInputJSONDelta:
		fmt.Print(deltaVariant.PartialJSON)
	}
case anthropic.BetaRawMessageStopEvent:
	fmt.Println()
}
```